A data engineer handed Claude a long audit of reporting queries an hour ago and has heard nothing since the first note. No alerts have arrived, so he suspects it has stopped.

On a longer task, Claude Tag keeps a progress checklist in a single message and edits it in place as it works. Those edits send no notification. He can open the thread and look for items ticked off since he last checked. If he prefers to be told, he says so in the request, and Claude will post a message in the thread at the bigger decision points:

```
@Claude audit the reporting queries linked in this channel, and post a message in the thread at the bigger decision points.
```